The Salesflare connector for Claude has both read and write access to data in the Salesflare CRM (customer relationship management system). That access has a condition attached: it follows the permissions of the Salesflare user who is connected. What Claude can view or change in Salesflare through the connector therefore depends on what that particular user is permitted to view or change.